**`/contact_center/variable_logs`**

Variable logs in the Zoom Contact Center API have their own path, `/contact_center/variable_logs`, separate from `/contact_center/variables`. GET on the collection lists the logs. A single log, identified by `variableLogId`, can be read with GET or deleted with DELETE. The endpoint inventory in the Zoom plugin of Anthropic's knowledge-work-plugins repository lists no operation for creating or updating a variable log.

```
GET    /contact_center/variable_logs                  listVariableLogs
GET    /contact_center/variable_logs/{variableLogId}  getVariableLog
DELETE /contact_center/variable_logs/{variableLogId}  deleteVariableLog
```